At a publishing house with several subsidiaries, Noor shared her style-guide workspace in Claude with an editors' group. Some editors opened it immediately, while those at a sister imprint never got in.

This is how group sharing of classic projects works on Claude's Enterprise plans, where the feature is in beta. A group can span child organizations, but a shared project stays scoped to its own organization. Group members get access only if they are also members of the organization the project belongs to, which the sister imprint's editors are not. Group visibility is not the cause. Visibility controls who can find a group in the picker, not who can reach a project that is already shared. Once shared, group members can open the project even if the group isn't visible to their organization.